**Which machines hold conversations and credentials?**

An administrator listing the machines that hold a user's conversations should start with the user's own computer, because settings, credentials, and conversations are all kept there. Any remote host reached through an SSH remote session belongs on the list too. That host keeps those sessions' conversations and, with most kinds of credential, is handed the inference credential. Handling at the inference endpoint varies from one provider to another. This is the storage model of Claude Desktop on third-party (3P).